An engineering manager learns that one of her staff has been invited into the technical leadership of the Model Context Protocol (MCP) project, and she needs to know what work the position involves. The position is Core Maintainer, and it has both standing meetings and ongoing responsibilities.

On the calendar, a Core Maintainer attends the Core Maintainer meeting every two weeks, along with Steering Group meetups. Beyond meetings, Core Maintainers steward MCP's design principles and roadmap and hold to long-term restraint in how the protocol evolves. They decide technical questions that are contested or that cut across areas, as well as governance matters, under the project's decision process. The role also includes representing the project externally, planning succession and watching the health of the community.